A hazardous-freight booking tool on Claude Opus 5.5 catches each refused request, places it on a queue, and has a worker resend it to a second model. The team wants to retire the queue.

Server-side fallback makes the API perform that retry itself. It is in beta on the Claude API and on Claude Models on Google Cloud (Anthropic managed). The developer sends the beta `server-side-fallback-2026-07-01` on `beta/messages/create` and adds one field:

```json
"fallbacks": "default"
```

With `"default"`, the refusal's category selects the model; a list of one to three permitted fallback models is the alternative. Two conditions apply. Only a refusal from a safety classifier triggers the retry, and a request without `fallbacks` never falls back, even with the beta. A refusal still stands if its category is excluded from server-side fallback or has no recommended model.